**Q: I'm nervous about the "Invite only" setting. If I switch our Claude organization to it during an IdP migration, doesn't everyone get removed and need a fresh invitation?**

Nobody is removed by that change. Setting the provisioning mode of a Claude or Claude Console organization to "Invite only" stops SCIM, the sync from your identity provider (IdP), from automatically managing users. Existing users remain in the organization; they are just no longer subject to SCIM events.

That is why the setting is used when switching identity providers: in invite only mode you can delete the old SCIM directory without triggering deprovisioning. You'll find the option under Global SSO Configuration on the "Identity and access" page. Change it about one hour after disabling SCIM pushes, on all connected organizations.